**How an agent in the Nakama fleet gets changed**

The Nakama is the fleet of sales agents that Shahboz Ibragimov, a business development representative on Anthropic's Japan team, runs on Claude Managed Agents (beta). One of its six agents is a coordinator that acts as the fleet's operations manager, updating the other agents' instructions and the shared knowledge base between runs. His October 2026 article describes how a change works.

1. **Write the request.** Ibragimov states what he wants in plain language in the Nakama's Slack channel. He is the only person who can post requests to change agents' instructions and system prompts.
2. **Wait for the coordinator.** It checks the channel every 15 minutes or so, picks up the request and makes the update.
3. **Let the history record it.** Each change to an agent's instructions is saved as a new version, so every agent has a numbered history of its instructions.
4. **Try the change while the schedule continues.** During a trial of a change, scheduled runs keep using the version that is deployed. A half-finished edit therefore stays out of the next day's run.
5. **Inspect any bad run.** A run that goes wrong can be opened in the Console, which shows each step the agent took.

The things being edited and run have counterparts in his earlier prototype in Claude. What had been a skill became the agent's system prompt, what had been a scheduled task became a schedule on the agent's deployment, and the shared folder that served as a knowledge base became a memory store. He still asks for changes in plain language, as he did in the prototype, but all requests now go through one Slack channel.